A developer building a long-running data-pipeline debugging agent on Managed Agents searches for the switch that condenses old history. Her earlier prototype, which called the Messages API directly, needed an explicit setting for this, and she worries her sessions will overflow without one.

There is no switch to find. In Managed Agents, compaction is always on: it compacts the session's conversation history to fit the context window. Compaction here means replacing older content with a summary.

The two products differ on this point. The Messages API makes threshold compaction opt-in and treats it as a beta feature. A request there needs the beta header `compact-2026-01-12` and a `compact_20260112` edit in `context_management.edits`, and summarizing starts at 150,000 input tokens by default. The setting she remembers belongs to that prototype, and her Managed Agents sessions are compacted without her enabling anything.